The wiki catalog of outside tools at a climbing-gym chain went stale within a month. A developer wants to regenerate it nightly, with an on/off state, any limits and a colleague to contact for each tool.

In Claude Enterprise, `GET /v1/organizations/connectors` in the Connectors API returns that inventory. Each connector shows whether it's on, which tools it restricts and who added it. The list includes any connectors that Anthropic added, so the catalog shouldn't assume that an employee added every row. Wherever an entry names a member, it carries the user ID, name and email address, which fills the contact column. What each custom role allows on one connector comes from `GET /v1/organizations/connectors/{connector_id}/rbac_roles`.

Use a Compliance Access Key with `read:compliance_org_data` while the Compliance API is on, and send `anthropic-beta: ce-connectors-2026-09-16`. The API is in beta and unavailable with HIPAA readiness enabled.